**Question:** Does the SVID type matter for Anthropic's Workload Identity Federation? I figured any SPIFFE credential would do, since they all identify the same workload.

**Answer:** The type matters. When a SPIFFE workload authenticates to the Claude API through Workload Identity Federation (WIF), Anthropic accepts JWT-SVIDs only. An X.509-SVID isn't accepted.

A JWT-SVID is an ordinary signed JSON Web Token whose `sub` claim is the workload's SPIFFE ID. Before you set up federation, confirm that each workload that will call the Claude API can obtain one. In SPIRE, the open-source reference implementation of SPIFFE, JWT-SVIDs are issued on demand through the Workload API. Request them with the audience `https://api.anthropic.com`.